The computer use tool (`computer_toolset_20260801`) in the Claude API leaves execution to the developer's application. The application goes through every `tool_use` block of a response in order. For each block it selects a handler from the member `name`, such as `left_click`, together with `toolset_name`, and then carries out that action with the block's `input` on a container or virtual machine that the developer controls.